**`client.beta.organization` in the Anthropic Python SDK**

`client.beta.organization` is the entry point to the Admin API in the Python SDK, and it sits under the client's `beta` namespace:

```python
client.beta.organization
```

The August 2026 Claude Cookbook recipe "Manage your organization with the Admin API" uses it for five tasks: inviting users, creating workspaces, auditing API keys, provisioning service accounts and reading rate limits. CJ Avilla wrote the recipe, which is listed under Observability.